**An idle arrived in the middle of a running workflow. How?**

*I was told a Claude Managed Agents (beta) session never idles while a dynamic workflow run is running, yet I just logged a `session.status_idle`.*

What you were told is nearly right. A running workflow run does keep the session in `running`, with a single exception: an idle whose `stop_reason` is `requires_action`. The session sends it when no thread is working and one thread is waiting on your client. A thread is the separate event stream and context in which each agent in the session works.

Check the stop reason on the event you logged. If it's `requires_action`, something is waiting for your answer. Keep in mind that the rule covers running runs only; a paused run doesn't hold the session in `running`.